**Moving execution versus opening a path to MCP servers**

Imagine a team that wants shell commands from its Claude Managed Agents (beta) sessions to run on its own hosts, while a second team only needs Anthropic to reach an MCP server on a private network. These are unrelated requirements with separate solutions. The first team needs a self-hosted sandbox, which controls the location of the agent's code execution. The second needs an MCP tunnel, which controls Anthropic's access to MCP servers in that network. Neither team is obliged to set up the other's feature.